**Q: If I remove a marketplace in Claude Code, the plugins I already installed from it stay put, right? I figure it only drops the catalog.**

They don't stay. The command is:

```bash
claude plugin marketplace remove <name>
```

It removes the marketplace, uninstalls that marketplace's plugins, and deletes their data, options, and secrets where it can. For a marketplace declared inline with `"source": "settings"`, removal also deletes its entry from your settings files.

If you're removing it only because Claude Code refuses its name as impersonating an official Anthropic marketplace, you can keep it another way. Rename an inline marketplace before removing the old name. For any other marketplace, wait for the maintainer's rename and run `claude plugin marketplace update <name>`.